**Q: Two of our subagents nearly always fire one after the other. How does single-agent-loop-kit handle a pair like that?**

That is a case for the `merge:<other>` verdict in the audit of Anthropic's single-agent-loop-kit. It applies when two subagents chain on each other's output, read the same data, or run together in most traces. Both inventory rows get the verdict, and each names the other agent.

The kit describes a merge as cheap and fairly safe because the main agent changes least: its list has one entry instead of two. Merging also removes a handoff and the summary lost in it. For ordering the work, a pair is ranked by the busier of the two. If both subagents are thin, the plan can fold the pair in one change instead of merging first.